**Tools of the Firecrawl plugin**

The Firecrawl plugin in the Claude marketplace, which is meant for searching and extracting web data, lists 13 tools. In the order that the marketplace page shows them, they are:

1. `firecrawl_developer_search`
2. `firecrawl_research_inspect_paper`
3. `firecrawl_research_read_paper`
4. `firecrawl_research_related_papers`
5. `firecrawl_research_search_papers`
6. `firecrawl_search`
7. `firecrawl_find_tools`
8. `firecrawl_scrape`
9. `firecrawl_search_feedback`
10. `firecrawl_gov_search`
11. `firecrawl_agent`
12. `firecrawl_agent_status`
13. `firecrawl_agent_activity`

Every name begins with the prefix `firecrawl_`.